# What session identities may not reach in a self-hosted Agent Proxy deployment

A deployment of Claude Code's self-hosted Agent Proxy (public beta) has runners, which host sessions, the proxy, which carries their outbound traffic, and, for on-demand runners, an orchestrator that starts them. All of their disks need protection. The proxy's disk holds its keys and any stored secrets. Runner and orchestrator disks can hold the environment secret or the code and transcripts of other sessions.

Sessions act through identities: the runners' identity, the proxy's cloud identity, and credentials kept in Claude Tag bundles or in the secrets file. Each must have limited rights and must give sessions no route to the machines, disks, snapshots, VM images, or secrets of the proxy, other runners, or the orchestrator. Four groups of rights are examples of what to rule out.

**Cloud projects or accounts** that host the proxy, a runner, or the orchestrator: creating, changing, or deleting VMs, running commands on VMs, deploying code, and reading or copying disks, snapshots, or VM images. A runner deleting its own VM is the exception.

**Kubernetes clusters** that host any of them: reading Secrets, exec into pods, and creating, changing, or deleting resources, in any namespace, as well as cluster-wide roles.

**Secret managers**: reading the secrets that the proxy, runners, or orchestrator use. The proxy may read its own, and each runner may read the secret it starts with.

**Identities and grants**: running workloads as, assuming, impersonating, or creating credentials for the identities used by the proxy's VM or the orchestrator. Granting is ruled out too, whether of these rights or of any role or permission in those projects, accounts, clusters, and secret managers.